# How to check keyboard and scroll inputs from the Claude computer toolset

An application that inspects computer toolset calls in the Claude beta Messages API can check each tool use block against its documented input type. These steps cover four actions.

1. **Look for `caller`.** This optional field, of type `BetaToolUseCaller`, tells you who invoked the call: either the model itself or a server tool working on its behalf. Because it is optional, a block can arrive without it.

2. **For `type`, read `text`.** `BetaComputerTypeInput` types a string on the keyboard, and `text` is the string to type. The `id` and text below are illustrative.

   ```json
   {
     "type": "tool_use",
     "id": "call_2",
     "name": "type",
     "toolset_name": "computer",
     "input": { "text": "hello world" }
   }
   ```

3. **For `hold_key`, read `text` differently.** In `BetaComputerHoldKeyInput`, `text` is a key or key combination to hold, expressed in the key syntax that the `key` action uses. Confirm that `duration`, measured in seconds, is no greater than 300.

4. **For `scroll`, confirm both required fields.** `BetaComputerScrollInput` needs `scroll_amount`, a number counting "clicks" of the scroll wheel, and `scroll_direction`. The direction type, `BetaComputerScrollDirection`, allows four values: `"up"`, `"down"`, `"left"` and `"right"`.

5. **For `cursor_position`, expect a query.** `BetaComputerCursorPositionInput` gets the cursor's current (x, y) pixel coordinate.